An example in the anthropic-sdk-typescript repository, home of the Anthropic SDK for TypeScript, is a file named `examples/<your-example>.ts` that carries the shebang line `#!/usr/bin/env node`. After creating it, a contributor makes it executable, builds the package and runs it against the API:

```sh
$ chmod +x examples/<your-example>.ts
$ pnpm build
$ node examples/<your-example>.ts
```

The last command hands a `.ts` file straight to `node`; Node.js 22.18 or later runs TypeScript files directly.